Grace's client owns private funds in two places: some inside his custodial account and some tracked on a separate platform. She asks whether her prep notes can merge them. The `/pre-meeting` skill in Anthropic's Claude for Financial Advisors plugin keeps them apart. Alternative investments among a custodian's positions aren't held away. The skill's held-away alts check, a light read of an alternative investments platform, returns a count or the platform's own totals rather than fund names, so the two can't be matched fund by fund. The skill tells Claude to note the custodian's alternatives on the held-away alts line, cite both sources, and never add them to the check's figures. If no alts platform was read in the check, that line isn't written, and the alternatives are listed with the custodian's other holdings, cited to the custodian.